A contractor handles AWS for a small company that makes a bird-call identification app on the Claude API. The app's developer wants to send him one complete message so that he can make an encryption key for Claude without any back-and-forth.

For customer-managed encryption keys (CMEK) with AWS KMS, the person creating the key needs two things. The first is AWS permission to create keys and set their key policies: `kms:CreateKey` and `kms:PutKeyPolicy`. The second is the Anthropic organization ID, which replaces `<ORGANIZATION_UUID>` in the key policy:

```json
"kms:EncryptionContext:anthropic:org_uuid": ["<ORGANIZATION_UUID>"]
```

The value to send is the UUID alone, without the `org_` prefix. The developer's message therefore asks the contractor to confirm both permissions and includes the bare UUID. In return, the contractor sends back the new key's ARN, which whoever adds the key in Claude needs.